The `--upgrade` flag releases the pin on skills referenced by a GitHub URL of the form `https://github.com/<owner>/<repo>/tree/<branch>/<dir>`. `ant apply`, the `ant` CLI command that manages Claude API resources from files, ordinarily keeps such a skill at the commit recorded in its lockfile, `claude-lock.json`. With the flag, it resolves those URLs again.

```bash
ant apply --upgrade
```